A car rental company drafts replies to customer messages with Claude Platform on AWS. Its servers may open connections only to approved destinations, so the developer approved `160.79.104.0/23` and `153.61.224.0/22`. Requests still don't get out.

Those two ranges are Anthropic's inbound IPv4 addresses, and API requests on Claude Platform on AWS don't go to them. They go to the cloud provider's endpoint:

```text
aws-external-anthropic.{region}.api.aws
```

The `{region}` placeholder is replaced with the AWS region of the company's workspace. This hostname resolves to AWS IP address ranges, so the rule that lets the requests leave has to cover that endpoint. AWS lists its ranges at `https://docs.aws.amazon.com/vpc/latest/userguide/aws-ip-ranges.html`.